Chemists use an electronic lab notebook, written in C#, that lets Claude run calculations with the code execution tool. The developer pastes the same setup code into each step so that variables get rebuilt, and would prefer that they simply carry over.

The tool version `code_execution_20260120` added REPL state persistence, meaning the interactive code session keeps its state. It was also the minimum version for programmatic tool calling. On June 18, 2026, the C# SDK gained support for it, along with the Python, TypeScript, Go, Java, Ruby, and PHP SDKs. Adopting it meant setting the tool's `type`, with no beta header:

```json
"type": "code_execution_20260120"
```

The notebook's model must be a supported one. The version was available on Claude Fable 5, Claude Mythos 5, Claude Opus 4.5 and newer, and Claude Sonnet 4.5 and newer.